**I assumed a freshly created Claude workspace inherits limits from our other ones. Do I need to review anything before sending traffic?**

It doesn't copy them. When you create workspaces to split zero data retention (ZDR) traffic from 30-day-retention traffic on the Claude API, Claude Platform on AWS, or Claude Models on Google Cloud (Anthropic managed), a new workspace takes none of the other workspaces' settings. Review its spend limits and rate limits first. If you use US-only inference, look at its data residency settings too. One more condition depends on how you got ZDR: if you signed ZDR terms outside the Verification Portal, ask your Anthropic account team before any traffic goes through the new workspace.